`after_id` moves a Compliance API List chats query (Claude Enterprise) forward to newer chats when it is set to the previous response's `last_id`. Forward means newer because results sort ascending by the `order_by` field, with `id` breaking ties. The parameter also works across runs. Store the final page's `last_id` from an `updated_at`-ordered export, then supply it at the start of the next run:

```bash
curl --fail-with-body -sS -G \
  "https://api.anthropic.com/v1/compliance/apps/chats" \
  -H "x-api-key: $ANTHROPIC_COMPLIANCE_ACCESS_KEY" \
  -H "anthropic-version: 2026-10-21" \
  --data-urlencode "order_by=updated_at" \
  --data-urlencode "after_id=$SAVED_LAST_ID"
```